Pet owners book grooming slots through a Ruby chat assistant, and its developer adds a line nudging Claude to confirm the breed. Afterwards the slot lookups vanish from the conversation. The cause is where that line runs. The assistant uses the beta tool runner in the Ruby SDK for the Claude API, a helper that executes tools and normally appends each assistant message and tool result by itself.

In Ruby, you take over message history only from inside an `each_message` or `each_streaming` block, and two actions do it there: calling `feed_messages`, or assigning a new value to `runner.params[:messages]`. The developer called `feed_messages` in an `each_message` block, so the runner skipped its append for that turn.

She can add the assistant message and tool result herself, or step with `next_message` and call `feed_messages` between steps, which leaves history with the runner.